**What Message Batches validate about a user profile ID at creation**

Message Batches on the Claude API look only at the format of the `anthropic-user-profile-id` header when the batch is created, unless the workspace has a user profile attached. The header holds the `uprof_` ID of the end customer whose requests fill the batch. An ID that is well formed but would fail the rest of the check, for example because of an organization mismatch, doesn't block creation. The failure surfaces afterward: each request gets an `errored` result containing an `invalid_request_error`.